**Three verdicts, one tool call: a scenario walk-through for Claude Managed Agents in Go**

Suppose an agent has a custom tool named `run_migration`, and a Go service executes it by hand using the beta Managed Agents API of the Anthropic Go SDK. When the agent wants the tool, the session produces an `agent.custom_tool_use` event. What the service does next depends on that event's `evaluated_permission`.

*The call is denied.* With `deny`, the migration stays untouched, and the service sends no tool result either. Answering a denied call is as wrong as running it.

*The call needs a confirmation.* With `ask`, order matters: the call is confirmed first, and only afterwards does the migration run.

*The call is allowed, or its `ask` has been confirmed.* The service runs the tool and reports back through `client.Beta.Sessions.Events.Send`, with a single event in the `OfUserCustomToolResult` variant:

```go
_, err = client.Beta.Sessions.Events.Send(ctx, session.ID, anthropic.BetaSessionEventSendParams{
    Events: []anthropic.BetaManagedAgentsEventParamsUnion{{
        OfUserCustomToolResult: &anthropic.BetaManagedAgentsUserCustomToolResultEventParams{
            CustomToolUseID: "sevt_abc123",
            Content: []anthropic.BetaManagedAgentsUserCustomToolResultEventParamsContentUnion{{
                OfText: &anthropic.BetaManagedAgentsTextBlockParam{Text: "Migration applied."},
            }},
        },
    }},
})
if err != nil {
    panic(err)
}
```

Here `sevt_abc123` stands for the ID of the `agent.custom_tool_use` event that is being answered. The tool's name, `run_migration`, does not belong in `CustomToolUseID`. `Content` is a slice of `BetaManagedAgentsUserCustomToolResultEventParamsContentUnion` values, so the text travels as an `OfText` element pointing to a `BetaManagedAgentsTextBlockParam`, with the string in its `Text` field.